`WorkflowStep` is the example Python dataclass in Anthropic's May 13, 2026 computer and browser use guide for a "workflow step", the fundamental unit of a recorded demonstration. Each step is a single action captured during recording. It requires an `action`, a human-readable `description` and a `timestamp`; the other fields are optional.

```python
from dataclasses import dataclass, field
from typing import Literal, Optional

@dataclass
class WorkflowStep:
    action: Literal["click", "type", "navigate", "scroll", "select"]
    description: str                         # Human-readable, e.g. "Click the Submit button"
    timestamp: float
    selector: Optional[str] = None           # CSS selector or XPath
    coordinates: Optional[dict] = None       # {"x": int, "y": int}
    url: Optional[str] = None
    screenshot: Optional[str] = None         # Base64-encoded screenshot
    viewport_dimensions: Optional[dict] = None  # {"width": int, "height": int}
    speech_transcript: Optional[str] = None  # Voice narration, if captured
    value: Optional[str] = None              # For type actions
```